**Q: Building a settings dropdown for "tool behavior" in our internal Claude API playground. What entries belong in it, and which should be preselected?**

Four entries, matching the values of the `tool_choice` request field:

- `{"type": "auto"}`: Claude decides whether to use tools. Preselect this one, since it is the API default.
- `{"type": "any"}`: Claude must use at least one tool.
- `{"type": "tool", "name": "..."}`: Claude must use the named tool, so this entry needs a second input for the name.
- `{"type": "none"}`: Claude cannot use tools.

Disable the `any` and `tool` entries when the selected model is Claude Fable 5.1 or 5.2, Claude Mythos 5.1 or 5.2, Claude Opus 5.5 or 5.6, or Claude Sonnet 5.5 or 5.6. Those eight models answer either value with a 400.